A security engineer at a software company, Mei, is asked whether blocking Claude's phone apps makes mobile access impossible, even for someone running a tampered build. She should answer no.

The Mobile app restriction setting on Team and Enterprise plans is a policy control for official Claude apps. Stopping a modified app or a custom client is not what it was designed for, and a restriction may briefly fail to apply during a service disruption. It also leaves Claude in a phone's browser untouched.

For stronger controls, Mei can pair the setting with SSO, device management and IP allowlisting. IP allowlisting is in public beta and is available on Enterprise plans.